**Q: I've sat on enough advisory panels to be cynical. When NDWA calls Ask Aya "worker-governed," isn't that just a group that gets shown the finished product?**

A: The National Domestic Workers Alliance (NDWA) describes something more involved. Governance of Ask Aya, its Claude-based support tool, runs through three councils: one for nannies, one for cleaners, and one for home care workers. Each consists of elected worker representatives from across the country. All three take part in an AI working group, and they shape product decisions monthly. Chief Strategy and Impact Officer Alistair Stephenson told Anthropic, "It's not a feedback afterthought, and it's not a group we send the PDF off to." He said the councils are baked into NDWA's working cycles.